`advisor_result` and `advisor_redacted_result` are the values `content.type` takes when an `advisor_tool_result` block reports success. Such blocks come from the beta advisor tool in the Claude Messages API, where an executor model gets guidance from an advisor model. The first variant puts readable advice in `text`; the second puts encrypted advice in `encrypted_content`. The advisor model in use determines which one arrives.

```json
{"type": "advisor_result", "text": "Use a channel-based coordination pattern..."}
```

```json
{"type": "advisor_redacted_result", "encrypted_content": "EqQBCkYIBRgC..."}
```